**`API Error: ANTHROPIC_FOUNDRY_RESOURCE must be a Foundry resource name`**

This Claude Code error means that the `ANTHROPIC_FOUNDRY_RESOURCE` environment variable contains something other than a bare Microsoft Foundry resource name, such as the endpoint URL or its host name. Claude Code rejected the value before any request went out. The message shows up where Claude's reply would have been, and it is not a startup warning. To recover, change the variable to the resource name alone, for example `my-resource`, and then restart Claude Code.